Five seconds was the point at which two Claude Code steps used to fail while endpoint-security software was scanning a new binary. Version 2.1.162 replaced that failure with waiting until the scanning is finished. The improvement covered the startup of the background service and the verification step performed by the `claude update` command.